**User notes and hidden analytics data in clarifying questions**

Besides picking an option, a user answering a Claude Code clarifying question can leave free-text notes, and the chosen option's preview content can travel with the answer. Python Agent SDK code finds both under the question's text in the `annotations` field of `AskUserQuestion`, as `notes` and `preview`. Analytics information such as `{"source": "remember"}` takes a different path: it goes in the optional `metadata` input, which the user doesn't see.

```python
def notes_for(result: dict, question_text: str):
    annotations = result.get("annotations") or {}
    return annotations.get(question_text, {}).get("notes")
```